Every turn an agent takes with Claude adds tokens to the conversation, so an agent that works for a long time can run out of room in the context window. Keeping the agent running across many turns without hitting that limit is a skill a developer can learn. It is one of the outcomes of the Claude Academy course on giving Claude the right context, which teaches it using the Messages API.